`"ttl": "1h"` sets a 1-hour time-to-live on a Claude prompt cache entry and is billed at 2× base input price on write. That premium pays off in one window only: a start-to-start gap of 5 to 60 minutes between requests sharing a prefix. Examples are a user replying after 20 minutes, or an agentic side-task or generation running past 5 minutes between reads. On Claude Fable 5.2, Claude Fable 5.1 and their Mythos counterparts, a keep-alive request on the 5-minute TTL is usually cheaper even then.

```json
"cache_control": {"type": "ephemeral", "ttl": "1h"}
```